What does Claude Platform keep while a cached prefix is live? It holds KV cache representations and cryptographic hashes in memory for the length of the cache TTL, the lifetime of the entry, and deletes them promptly after expiry. It stores neither the prompts nor Claude's outputs. The feature in question, prompt caching, is eligible for zero data retention (ZDR), with the exception that Covered Models are subject to restrictions.